**Worked example: signing up Example Corp as an API customer**

Example Corp has just bought Claude API access from a reseller, and the reseller wants the company's traffic attributed to it. The tool for this is a user profile, a record on the Claude API that represents one end customer. Example Corp gets a single profile, however many of its employees send requests.

In the code below, `client` is a Python SDK client that authenticates with a Developer API key. The `/v1/user_profiles` endpoints also accept a token with the `workspace:developer` scope. Either credential must come from a person or service account with the developer role or higher, and an Admin API key is not accepted.

```python
profile = client.user_profiles.create(
    name="Example Corp",
    access_type="passthrough",
    external_user_details={"reference_id": "cust-123"},
)
message = client.messages.create(
    model="claude-opus-5-6",
    max_tokens=16000,
    messages=[{"role": "user", "content": "Hello"}],
    user_profile_id=profile.id,
)
```

The first call runs once, at sign-up. It returns a profile whose `id` is a `uprof_` value, and the reseller saves that value on its customer record because the create call isn't idempotent. The second call is an ordinary Messages request to `claude-opus-5-6` with one addition, `user_profile_id=profile.id`. Every later request for Example Corp passes the saved ID in the same argument, since a request with no profile isn't attributed to any customer.

A TypeScript service would register the customer with `client.userProfiles.create` and keep the returned `id` in the same way.

The registration step cannot run against Amazon Bedrock, Vertex AI or Microsoft Foundry, because those platforms lack the user profile endpoints. A reseller that serves traffic there still creates the profile in a Claude API organization. For Bedrock and Vertex AI, an organization on Claude Platform on AWS is an alternative.